Replacing a running Docker Compose stack of self-hosted Claude Managed Agents with a new release takes two steps, and both refer to the new archive's `compose` directory by its full path, written here as `<new-directory>`. First, from the old Compose directory, stop the old stack on the condition that the new settings file is in place:

```bash
ls "<new-directory>/.env" && docker compose down
```

Next, change directory, then build and launch the new release with a command that waits for a healthy server:

```bash
cd "<new-directory>" && docker compose up --build -d
```